**Briefing: the Subbly plugin in the Claude marketplace**

Subbly is one of the plugins listed in the Claude marketplace. Its listing calls it "The all-in-one ecommerce platform" and says that it lets users apply AI to launch, run and grow any ecommerce or subscription ecommerce business model.

**Who Subbly says it serves.** According to the listing, the platform is used by two groups: first-time entrepreneurs and established brands that are scaling. The listing also claims that Subbly supplies everything needed to start building an ecommerce website with AI and then to grow the business. New users can begin with a free trial.

**Subscription tools.** The tools are the named operations that come with the plugin. Since subscription ecommerce is part of how Subbly describes itself, several tool names concern subscriptions. Two of them deal with discounts, `apply_subscription_discount` and `apply_subscription_item_discount`, whose names differ in whether they refer to a subscription or to a subscription item. Three begin with "change": `change_subscription_item_plan`, `change_subscription_item_variant` and `change_subscription_plans`. Cancellation appears as `cancel_subscription`.

**Batch, order and customer tools.** The plugin includes four tools whose names start with "batch": `batch_bundle_items`, `batch_collection_items`, `batch_order_shipping_items` and `batch_variants`. Alongside them are `cancel_order`, `change_customer_balance`, `create_address` and `create_bundle`. Orders and subscriptions therefore each have their own cancel tool, and bundles appear both in a create tool and in a batch tool for their items.